Planning headcount, designing an organization and optimizing team structure are handled by a single skill in Anthropic's human-resources plugin, the people operations plugin designed primarily for Cowork. Anyone looking for its instructions in the anthropics/knowledge-work-plugins repository will find them at `human-resources/skills/org-planning/SKILL.md`, where the front matter gives the skill's name:

```yaml
name: org-planning
```

That name, org-planning, also appears as the folder name in the file's path.